**`max_tokens` with thinking on**

`max_tokens` is a stop that the Claude API enforces on a single response, and the model cannot see it. When thinking is on, the cap is consumed by thinking and tool calls in addition to text. Setting it low in pursuit of speed can therefore end a request before any answer has been written. Treat `max_tokens` as a backstop set above what healthy responses need. That holds even where general latency advice presents it as a way to limit output.